Automating upkeep for a ferry-ticketing agent, a developer writes a script that recreates the proxy's certificate authority and key and then exits. A reviewer asks whether anything comes after that. The deployment is self-hosted Claude Managed Agents on Kubernetes, and the proxy is the egress gateway, `cma-egress`, which sits between sandboxes and the internet.

Renewal has a closing step that the script lacks: both the servers and the gateway must be restarted. They live in different namespaces, so it takes two commands:

```bash
kubectl -n cma-server rollout restart deployment -l anthropic.com/role=server
kubectl -n cma rollout restart deployment/cma-egress
```

The first selects the server deployments in `cma-server` by the label `anthropic.com/role=server`. The second names the gateway's deployment in `cma`. The script should run only when no session is active, since the certificate is to be renewed while no session runs.